**Q: I'm new to legal tech. How do the pieces of Anthropic's legal offering fit together?**

A: Anthropic's article "Claude for the legal industry" describes three building blocks. The first is MCP connectors, which bring legal work into Claude: the documents, communications and records tied to specific matters. The second is practice-area plugins, which package the tasks that lawyers run most often. The third is customization. Because connectors and plugins are both built on open protocols, law firms and in-house teams can adjust Claude to match the way they actually practice. Anthropic presents these blocks as the way Claude connects to the legal technology stack, which includes contract lifecycle systems, research platforms, document management, e-discovery, data rooms and firm-specific precedents.